**How many requests can one failing model call send in Claude Code?**

At most 14, provided the default retry settings are in use. That ceiling arrived on September 30, 2026, when Claude Code 2.1.286 reworked how failed API requests are retried so that one limit covers the entire model call. To see whether an installation is at that version or later, print its version number:

```
claude --version
```